**How do I give a Claude Managed Agents session its next task from Python?**

*I've created a session, but nothing is happening. What do I call to get the agent working?*

Send it a `user.message` event. Claude Managed Agents (beta) is driven by events, and `user.message` is the one that both starts the agent's work and continues it later. With the Python SDK:

```python
client.beta.sessions.events.send(
    session.id,
    events=[
        {
            "type": "user.message",
            "content": [
                {"type": "text", "text": "Analyze the performance of the sort function in utils.py"},
            ],
        },
    ],
)
```

The first argument is the session ID, and `events` is a list. Your text goes in a `text` block inside `content`. If you plan to stream the session's output, open the stream before sending, because a stream only delivers events emitted after it opens.